Only one edit to a computed day record is permitted in the morning-plant-pulse skill of Anthropic's Claude for Manufacturing plugin. If Claude traced commitment impact for an exception, such as a late job or a machine down, it puts that finding in the day's `exceptions`. Every other field stays exactly as the compute engine, `pulse_compute.py`, wrote it, and the skill has Claude store the records unaltered from `day_records.json`.